**The SAE report form in Anthropic's clinical trial protocol skill**

The serious adverse event (SAE) report form described by Anthropic's clinical trial protocol skill holds these items:

- Participant information: study ID, initials, age and sex
- Event term, start/stop dates and outcome
- The seriousness criterion met, such as death, life-threatening or hospitalization
- Severity grade under the Common Terminology Criteria for Adverse Events (CTCAE)
- Relationship to the intervention
- Expectedness: expected or unexpected
- Action taken with the intervention: held, reduced, discontinued or none
- Concomitant medications and procedures
- An investigator narrative of the event, its clinical course and outcome